Claude Code opens a project in one of two ways. In Claude Desktop, the user starts a new session in the "Code" tab and chooses the folder of the repository to work on. In the terminal, the user moves into the repository and launches the tool from there:

```
cd path/to/your/project
claude
```

No upload or attachment step follows in either case, because Claude Code reads the project's files on demand.